A freelance mobile developer, Tomás, wants Claude to work through a client's backlog across two repositories while he handles meetings. He has never linked Claude to GitHub and wants the checklist before he starts.

Claude Code's Projects feature fits the job: one ongoing conversation in which Claude starts a thread for each task. It is in public beta on Pro, Max, Ultra, Team, and Enterprise plans. GitHub access for a project takes three steps:

1. Connect your GitHub account. A first visit to claude.ai/code walks you through this.
2. Install the Claude GitHub App from github.com/apps/claude and grant it the repositories the project will use. For a repository owned by a GitHub organization, only an organization owner can complete the install.
3. For any GitHub organization that enforces SAML SSO, sign in to it with SSO on GitHub, then reconnect GitHub.